A new account manager wants background on a client, and the material is scattered across SharePoint team documents, company-wide Slack channels and files that colleagues have shared. He has been searching each tool separately.

In the Claude app, the place to search across an organization's tools at once is a project in the sidebar named "Ask [Your Company Name]", shown with his company's name. It is a separate project that an admin sets up and connects to company-wide sources. When he works in it, Claude searches the tools connected to the project: shared documents, team channels and company knowledge bases. Results follow his own permissions in each tool. The exception is a custom connector set up with a shared credential, such as an API key, where everyone sees what that credential can access.